Rate limits for Claude's `messages/count_tokens` endpoint are tracked apart from the rate limits for creating messages with the Messages API. The independence runs in both directions. Requests that count tokens do not use up any of the message creation allowance, and messages sent to Claude do not reduce how many token counting requests remain available under your usage tier.